**Q: We want to absorb the cost of a free demo feature but charge linked customers for everything else. Can Linked billing split it that way?**

For most organizations, yes. Claude Platform's Linked billing (beta) lets you decide who pays on each Claude API request. For the paid features, set `bill_to` in `billing_policy` to `"user_profile"` and the customer pays. For the demo, omit `billing_policy` or set `bill_to` to `"self"` and you pay. Any request that sends `billing_policy` needs the `user-profiles-billing-2026-10-01` beta header.

One exception applies. If Anthropic has limited your organization to billing customers, you must bill the customer, and the Claude API refuses requests you try to pay for with `linked_billing_required`.